Breaking down Claude Code usage metrics by a custom dimension, such as which team or which repo the usage belongs to, became possible in version 2.1.161. The release did this by attaching extra labels to metric datapoints. The labels are taken from the values that have been set in `OTEL_RESOURCE_ATTRIBUTES`.